Three scripts at a property-management company each carry a pasted copy of the same maintenance-triage prompt and tool list. Someone edited one copy last month, and now nobody is sure which wording is current.

In Claude Managed Agents, Anthropic's hosted agent service, that definition lives in an agent config. An agent config holds four things: the agent's tools, its skills, its model and its system prompt. It is reusable, so the company defines the triage agent once and uses it for many sessions, a session being one run of the agent. It is also versioned, which gives the team versions to refer to in place of drifting copies.

Sandbox details stay out of the agent config. Those belong to a separate environment config, which the developer supplies alongside it.